**Which Claude Code setting lets it edit folders outside the working directory, and what does the JSON look like?**

Use `additionalDirectories`, which is nested under `permissions` in Claude Code's `.claude/settings.json`. It lists directories outside the working directory that Claude may read and edit. This file, saved as `packages/api/.claude/settings.json`, opens two sibling packages:

```json
{
  "permissions": {
    "additionalDirectories": [
      "../shared",
      "../web"
    ]
  }
}
```

Start Claude from `packages/api/` with that configuration, and it can read and edit files in `packages/shared/` and `packages/web/`. Relative entries resolve against the directory you start Claude from. Be aware that directories granted through this setting do not load their CLAUDE.md or `.claude/rules/` files.